Lauren Stewart's agent connects to many Model Context Protocol (MCP) servers, and she keeps a hand-edited config file noting which of them handle background jobs or interactive panels. The file goes stale whenever a server owner ships an update.

The protocol gives her client a direct way to find out. An MCP client reads the server's `extensions` from the `server/discover` response, which shows the extensions that server supports, for example Tasks (`io.modelcontextprotocol/tasks`) or MCP Apps (`io.modelcontextprotocol/ui`). Lauren can drop the file and check that response instead. Seeing an extension there is only half the condition: extensions are opt-in on both sides, so her client must also declare support in the `extensions` field of the `io.modelcontextprotocol/clientCapabilities` it sends in each request's `_meta`.